**Counting tokens on Amazon Bedrock from Python**

Developers who reach Claude through Amazon Bedrock and want to count tokens got that ability in the Anthropic Python SDK's Bedrock client on 2026-12-16. On that date the SDK also began representing IAM users and root users as caller types for Amazon Bedrock. The release to upgrade to for both additions is version 2.22.0.